**Q: We run Infor M3. Am I right that data-consolidate in Claude for Manufacturing pulls our orders and inventory from it by connector, the same way it would from NetSuite?**

Yes. In the data-consolidate skill, five inputs come from the ERP (enterprise resource planning system) by connector, and the ERP can be NetSuite or Infor M3: the item/part master, sales orders, production work orders, purchase orders and suppliers, and inventory positions.

M3 does carry an extra instruction. The file `shared/erp-connectors.md` says which M3 call fills each input and what M3 does not give, and the skill tells Claude to read that file before an M3 pull. Routings are one input handled differently, since on Infor M3 they always come from the export.